**After changing a marketplace's default installation setting, none of the plugins' `updated_at` values moved. Did the change fail?**

Unchanged timestamps do not indicate a failure. When you set `default_installation_preference` with `POST /v1/organizations/plugin_marketplaces/{marketplace_id}` in the Claude Enterprise Plugins API, no plugin's `updated_at` is altered, even for plugins that inherit the new default.

The change is recorded as a single `marketplace_updated` event, and no per-plugin events accompany it. A job that watches plugin timestamps or per-plugin events will therefore miss it and should look for `marketplace_updated` instead. To confirm the write, read `default_installation_preference` on the marketplace object that the request returns.